**How to give and withdraw access to a private Claude project**

These steps apply to Claude projects on Team and Enterprise plans.

*Invite people*

1. Click "Share" to the right of the project name.
2. In the window that opens, enter the name or email address of someone in your organization. To invite many people at once, copy a list of email addresses and paste it into the "Add people or groups" field.
3. Pick a permission level.
   - "Can view" lets the member see the project's contents, knowledge, and instructions and chat within the project, with no ability to edit it.
   - "Can edit" lets the member change project instructions and knowledge, update member settings, and actively contribute.

The invitation covers the project and its knowledge base. Your own chats in the project are not included, and they remain private unless you decide to share them.

*What the invited person sees*

An email notification tells the new member about the shared project and states their permission level. The project is also listed in the "Shared with you" tab of their Projects section.

*Remove someone*

Removal is done by a project member who holds "Can edit" permissions.

1. Open the project's "Share" menu.
2. Click the role shown to the right of the member's name.
3. Select "Remove access."

From then on, the removed person cannot reach the project or its content.